**Enterprise organizations that turned Skills off earlier**

An earlier decision to turn Skills off still counts for a Claude Enterprise organization. Such an organization falls under the block on synced plugins that has applied to Cowork and to the Code tab in Claude Desktop since November 30, 2026. The reason is a rename: the switch once labeled "Skills" is now called "Plugins and skills".